**Clients are switched off ahead of our upgrade. Now what, wait and hope? I need to confirm that self-hosted Claude Managed Agents has gone quiet.**

You can check directly. Open a second terminal that points to your server and list the running sessions:

```bash
ant beta:sessions list --status running
```

Run it again and again until no session is running. If a session doesn't finish, interrupt the agent.

The step is the same on Kubernetes and on Docker Compose. Keep it out of your first terminal: on Compose, that one has `ANTHROPIC_BASE_URL`, `ANTHROPIC_API_KEY`, and `ANTHROPIC_AUTH_TOKEN` unset so that they don't get passed to the server.